**Q: Managed Agents async tools, Python SDK. How do I tell the turn finished?**

Watch for a `session.status_idle` event and read its stop reason. In a Claude Managed Agents client (beta) that runs a custom tool in the background, this handler inside the event stream loop prints the closing line:

```python
case "session.status_idle":
    if event.stop_reason.type != "requires_action":
        print(f"Session idle: {event.stop_reason.type}")
        break
```

When the stop reason is `end_turn`, the final output is:

```text
Session idle: end_turn
```

That line marks the turn as over. An idle event carrying `requires_action` means something different: a tool call is still waiting on your code, so the loop goes on reading events.